Data-handling settings can prevent an organization from saving comments on Security posture attestations in claude.ai, and the settings of a HIPAA-ready Enterprise plan are one example. A comment is the written answer saved with an attestation about a security control. When comments cannot be saved, the Security posture page displays no comment box and does not ask for an answer as someone attests. Such a setting still applies if the organization also uses customer-managed encryption keys (CMEK) or zero data retention (ZDR) for Claude Code.